**Incident write-up: keystrokes sent after a failed click**

*Setup.* A Python agent drove a desktop through `computer_toolset_20260801` with Claude Opus 5.5. In one turn the model returned a batch action, meaning several member calls at once: `left_click` on a search field, `type` with a query, then `key`.

*What happened.* The click handler raised an exception. The executor logged it and carried on, so the query was typed without the search field ever having been clicked.

*Cause.* The executor treated the calls as independent. The model had planned the batch assuming each earlier action would succeed. The rule is to run the actions in order and answer each one, but to skip the rest once one fails.

*Fix.* Each handler call is now wrapped in `try`/`except`, and a flag remembers the failure for the rest of the turn. `handle_computer_action` is the application's dispatcher, and `result` is the `tool_result` being built for `block`:

```python
if failed:
    result["content"] = "Not executed: an earlier computer action in this turn failed."
    result["is_error"] = True
else:
    try:
        result["content"] = handle_computer_action(block.name, block.input)
    except Exception as err:
        result["content"] = f"Error: {err}"
        result["is_error"] = True
        failed = True
```

`failed` starts as `False` for each response.

*Second finding.* The log line never reached the model. A failed action has to be reported as a `tool_result` with `is_error: true`, a short description and `"toolset_name": "computer"`. For a failed screenshot, the block in the user message looks like this:

```json
{"type": "tool_result", "tool_use_id": "toolu_01A09q90qw90lq917835lq9", "toolset_name": "computer", "content": "Error: Failed to capture screenshot. Display may be locked or unavailable.", "is_error": true}
```